**Reference card: the four object types that Claude Enterprise group endpoints return**

Responses from the group endpoints of the Admin API, which exist only for Claude Enterprise (claude.ai) organizations, carry a `type` field that names what came back.

| `type` | Returned by | Scope |
| --- | --- | --- |
| `rbac_group` | Creating a group | `write:rbac_groups` |
| `rbac_group_member` | Each entry when listing members | `read:rbac_groups` |
| `rbac_group_member_deleted` | Removing a member | `write:rbac_groups` |
| `rbac_group_deleted` | Deleting a group | `write:rbac_groups` |

**`rbac_group`.** A freshly created group has an ID prefixed with `rbac_group_`, a `source_type` of `"direct"` (created by the enterprise itself) and an empty `role_ids` list:

```json
{
  "type": "rbac_group",
  "id": "rbac_group_01UvWxYzAbCdEfGhIjKlMn",
  "name": "Engineering",
  "source_type": "direct",
  "role_ids": [],
  "created_at": "2026-07-09T18:00:00Z",
  "updated_at": "2026-07-09T18:00:00Z"
}
```

**`rbac_group_member`.** `GET /v1/organizations/rbac_groups/{rbac_group_id}/members` returns these entries oldest first, each with `rbac_group_id`, `user_id`, `email` and `created_at`. Adding a member returns an object of the same type.

**`rbac_group_member_deleted`.** `DELETE /v1/organizations/rbac_groups/{rbac_group_id}/members/{user_id}` answers with this type plus `rbac_group_id` and `user_id`. The person leaves the group and stays in their organization. A user who is not in the group produces a 404.

**`rbac_group_deleted`.** `DELETE /v1/organizations/rbac_groups/{rbac_group_id}` answers with this type and the group's `id`. The Python SDK call is:

```python
deleted_group = client.beta.organization.rbac_groups.delete(
    "rbac_group_01UvWxYzAbCdEfGhIjKlMn"
)
```

Neither deletion object is returned for a `scim` group, which the identity provider provisions and owns. Deleting such a group or removing one of its members returns 400.